Each reply from a mail app's subject-line suggester is about six words long. Its developer left every reasoning setting out of the Claude API request and assumed that those six words were all the output being paid for. The output-token count is far higher.

When a request omits both `thinking` and `effort`, the model's default applies. If that default runs thinking, the thinking tokens are a hidden output-token line item. Defaults differ by model and change across releases, so the developer should look up what this exact model does with both parameters omitted, in the current documentation or the live Models API.

Logged usage can confirm the size. Where the response carries it, the field `usage.output_tokens_details.thinking_tokens` meters thinking spend directly. If the app does not log `response.usage` yet, adding that logging is a free win in itself.